**When a tool server silently goes missing**

Aiko runs Claude Code unattended in a nightly job, and one morning the tools from one of her MCP (Model Context Protocol) servers were absent. She had been comparing config files by eye to find the cause.

Claude Code 2.1.219 (July 24, 2026) added three diagnostics for cases like hers:

- The headless stream-json init event gained `mcp_server_errors`, which lists the `--mcp-config` entries that config validation skipped. Terminal runs print a startup warning.
- `claude mcp list` and `/mcp` began showing the HTTP status and error text when a server fails to connect.
- A new warning flagged MCP config values with hidden leading or trailing whitespace.

Aiko's job can read `mcp_server_errors` to detect a skipped entry, and she can run `claude mcp list` to see why a connection failed.